Spreadsheet handling from Anthropic and expertise you uploaded yourself can sit side by side on a single Claude Managed Agents (beta) agent. List both as skills, marking the pre-built one `anthropic` and your own `custom`. In the Anthropic Python SDK, that list is the `skills` argument of `client.beta.agents.create`, shown here for a `claude-opus-5-6` agent:

```python
client.beta.agents.create(
    name="Financial Analyst",
    model="claude-opus-5-6",
    system="You are a financial analysis agent.",
    skills=[
        {"type": "anthropic", "skill_id": "xlsx"},
        {"type": "custom", "skill_id": "skill_01AbCdEfGhIjKlMnOpQrStUv", "version": "latest"},
    ],
)
```